Say nine of a user's Security posture attestation changes are already in your SIEM (security information and event management system), and a tenth from the same hour arrives late from the Compliance API Activity Feed. With an example threshold of 10, counting only newly stored activities would miss the burst. Count across everything stored, and raise the alert only when the group includes something stored since the last run. To reflect how fast the person worked, instead of how fast you ingested, slide the window over `created_at`.